**Q:** New to Claude development in Java. I keep running into three similar artifact names from `com.anthropic`. Are they competing libraries or old and new versions of the same thing?

**A:** Neither. Together they make up the Anthropic Java SDK, which is split into three artifacts: `anthropic-java-core`, `anthropic-java-client-okhttp` and `anthropic-java`. The split lets you swap out the SDK's default HTTP client without dragging in dependencies you don't need. Core holds the SDK logic with no dependency on OkHttp, the OkHttp artifact supplies the OkHttp-based clients, and `anthropic-java` exposes both. For an ordinary project, `anthropic-java` is the one you install:

```kotlin
implementation("com.anthropic:anthropic-java:3.27.0")
```